Amazon Bedrock and its counterpart Amazon Bedrock (bedrock-runtime) have identical listings for Claude's multilingual support, the capability to process and generate text in many languages. On each, the Messages API is Available for all models. Managed Agents does not appear for multilingual support on either of them. A developer using one of these two platforms to serve, say, Korean and Spanish speakers would do so through the Messages API with whichever Claude model suits the job.